Remember, a memory plugin for Claude Code, processes conversations through a pipeline that works in layers. In the first layer, sessions are extracted and filtered. In the next, Claude Haiku summarizes the filtered material and the summaries go into daily buffers, which hold a day's entries. Extraction and filtering always come before summarization in this order of steps.